The branching notes in the corporate-legal `/cold-start-interview` skill, from Anthropic's anthropics/claude-for-legal repository, decide how escalation is asked about. Legal aid and clinic users are routed toward a supervision-model framing: who supervises, and when a matter goes up to the supervising attorney. For government users the question is adapted to the approval chain inside the agency or office. In-house, midsize and large-firm users are asked the standard escalation chain question in Part 1, the company profile.